**`allowedWorkspaceFolders` and `ro` folders in Claude Desktop SSH sessions**

`allowedWorkspaceFolders`, a managed configuration key for Claude Desktop, changed in v2.31226.0 (2026-10-08). From that release, Claude's file tools in SSH sessions could no longer modify a folder marked `ro`, matching what already held in a local Code session. Two kinds of host are exceptions. The restriction is not enforced on Windows hosts, and it is not enforced on a host that has Claude Code managed settings of its own, unless those settings set `parentSettingsBehavior` to `merge`.